Passengers of an island ferry line see service notices that Claude drafts as XML. Some replies open with a friendly sentence ahead of the first tag, so the developer wrote string-trimming code that deletes everything before the `<`.

On Claude models that support it, prefilling addresses this directly. The developer writes the beginning of the desired format in the `Assistant` turn, which bypasses Claude's preamble and enforces the structure. With the full notice template in the user turn, the prefill is short:

```xml
<notice>
    <route>
```

Claude continues from that point with the route name and the rest of the notice.

Check the model first. Prefilling is not supported on Claude 4.6 and later models or on Claude Mythos Preview. A ferry app built on one of those should use system prompt instructions for the format, or structured outputs on models that support it.